**When I ask for a ballpark federal income tax number, the tax-season-organizer skill runs my income through every bracket one by one, doesn't it?**

Not for a rough estimate. The skill in Anthropic's Small Business plugin does carry a 2025 single-filer bracket table, but for a rough figure it tells Claude to apply a single effective rate, meaning one percentage rather than a series of bracket rates. The default is 22% for most small-business owners, unless the user gives more information. Claude is also instructed to note this assumption explicitly, so that the 22% default is visible in the output and your accountant can adjust it.